**New approval prompts from the GitHub connector**

After an update, a release manager notices that Claude Desktop asks permission each time it edits an issue or a label on GitHub. She asks her administrator whether the prompts can go.

Claude Desktop v3.6556.1 (2026-10-22) changed `managedMcpServers` entries with `server: "github"`. Nine more write tools began asking before every call, among them `issue_write`, `pull_request_review_write` and `label_write`. The administrator could still allow them through the entry's `toolPolicy`, with a key that is the tool's exact name or `"*"`.

The same release treated `actions_run_trigger` more strictly. It began asking before every call whatever `toolPolicy` says, although `toolPolicy` can still block it. v4.29.0 (2026-10-27) later made `pull_request_review_write` always ask as well, so that prompt can no longer be removed, while `issue_write` and `label_write` can be allowed.